**Importing configs, reviewing MCP Apps, Docker, and hosting**

A developer working on Model Context Protocol (MCP) servers may want to bring in an existing client config, review something built with the official MCP Apps extension, work with Docker, or set up network hosting. Each of these four jobs is covered by one of the recipes for the MCP Inspector (`@modelcontextprotocol/inspector`). For container use, one warning applies: in containers with a mounted volume there is no OS keychain, so secrets are saved to `~/.mcp-inspector/secrets.json`, unencrypted unless a key is supplied.